Two release lists are giving a technical writer trouble. A small internal tool has a handful of releases, while the flagship product has years of them, and she needs both lists out of Jira Cloud for the changelogs.

Jira calls these releases versions, and its REST API has two list endpoints whose paths differ by one letter. The Jira API reference in the jira-api skill of Anthropic's claude-tag-plugins repository distinguishes them:

```
GET /rest/api/3/project/{keyOrId}/versions   # plural: all versions, unpaged
GET /rest/api/3/project/{keyOrId}/version    # singular: paged list
```

The plural form returns every version at once and suits small lists, so she uses it for the internal tool. The singular form returns the versions in pages, which is the one she picks for the flagship product's long history.